**Nothing is broken, I just have a question about one of the models. Whom do I ask?**

*First week on the job. My team reaches Claude through our Google Cloud project, using the offering called Claude Models on Google Cloud (Anthropic managed). My question isn't about invoices or logins, only about the model.*

Ask Anthropic Support, at https://support.claude.com/en/articles/9015913-how-to-get-support. Its scope for Claude Models on Google Cloud (Anthropic managed) is Claude itself, and models are part of that, as are API errors and rate limits. Anthropic runs the Claude API in this offering, while Google Cloud handles access and billing. Save Google Cloud Support for the day your question turns to your Google Cloud account, access, or billing.